`anthropic-workspace-id`, a Claude API response header, confirms which workspace's usage, cost and rate limits a request counted toward. Its value can be compared with two fields. One is `workspace_id` in the rows of the Usage and Cost Analytics API. The other is `scope` on Developer API keys in the Admin API, which holds the ID of the workspace a key is scoped to. For the default workspace, both fields carry the same ID that the header does.